**Q: Ever since I connected my computer to a Claude Code cloud session, it keeps showing "Sign in again to load this session". We have Require trusted devices turned off, so shouldn't this be impossible?**

It can happen with **Require trusted devices** off. After you connect your computer to a cloud session, that session can ask you to sign in again even when the setting is disabled.

To end the prompts, carry your work over to a new cloud session:

1. If the current session can push to a repository, sign in and ask Claude to commit and push what you've done.
2. Create a new cloud session from the branch you pushed, and don't connect your computer to it.